The Claude Cookbook recipe "Using Haiku as a sub-agent" (published March 13, 2024) has Claude Haiku 5.5 sub-agents extract information from Apple's four quarterly earnings PDFs for fiscal 2023. In its sample run, the extractions appear one after another, and each sits inside an XML `<info>` tag whose `quarter` attribute names the quarter:

```xml
<info quarter="Q2">…</info>
<info quarter="Q1">…</info>
```

The Q2 extraction closes with `</info>` and the Q1 extraction opens right after it. Because of the label, each figure can be traced to the document it came from.